**I never asked for thinking, so can my Claude Opus 5.6 code just ignore thinking blocks?**

Not safely. Adaptive thinking is always on for Claude Opus 5.6, and its blocks matter both when you read a response and when you send history.

On the way in, `thinking` blocks can come first in a Messages API response, ahead of the text. Check each block's type before reading it, as in this Python loop:

```python
for block in response.content:
    if block.type == "text":
        print(block.text)
```

On the way out, a request that sends thinking blocks back must keep the earlier turns of the conversation unchanged. If your code edits those turns, the request can return a 400 error.